**Adding ratings and scan results to MCP server metadata**

A rating of 4.5, a download count of 12345, and a scan that found 0 vulnerabilities are the kind of data a subregistry might attach to a server. A subregistry is a downstream consumer of the MCP Registry (currently in preview) that also implements the registry's OpenAPI spec. It is advised to group its additions under a key that reflects itself, and that key goes inside the `_meta` field of `server.json`:

```json
"_meta": {
  "com.example.subregistry/custom": {
    "user_rating": 4.5,
    "download_count": 12345,
    "security_scan": {
      "last_scanned": "2025-10-23T12:00:00Z",
      "vulnerabilities_found": 0
    }
  }
}
```